**Q: Remote Control stopped being available in Claude Code after I set `ANTHROPIC_API_KEY`. I'm still logged in to Claude.ai. Is the key the cause?**

A: Yes. Since Claude Code 2.1.139, four features are disabled whenever `ANTHROPIC_API_KEY`, `apiKeyHelper` or `ANTHROPIC_AUTH_TOKEN` is set: Remote Control, `/schedule`, claude.ai MCP connectors, and notification preferences. An existing Claude.ai login does not override this, so having both a login and a key still leaves those features off. Unset the API key to use them again. It is worth checking all three names, because any one of them triggers the behavior.